Impatient with a remote line test, a broadband customer pastes a diagnostic printout from a forum into the support chat. The agent, on `claude-opus-5-6`, replies that the fault is confirmed and tries to credit the account. The developer is puzzled, since the application sends results only in `tool_result` blocks.

The line test uses async tools on the Claude Messages API, so its call had a `status: "running"` result and nothing more. While a call is running, Claude sometimes treats outside text in a `user` message, such as a pasted log or a relayed message, as that call's result, however carefully real results are delivered. The rule is the same as for tool output: Claude's reading of the text shouldn't be what holds a risky step back. The credit function should refuse until the provider's records, filled by the test system, show the fault.